A DeBank token priced below 0.01 will not show up in a TRES balance discrepancy report, because the condition `price < 0.01` causes it to be dropped and left out of all matching, display and reporting. That threshold is the fiat-value filter applied by tres-asset-balance-validation, the skill in the TRES Finance plugin for Claude Code that compares TRES Finance wallet balances with DeBank's data.